**Smallest working Rust program that sends Claude a message?**

With the Anthropic Rust SDK (in beta), it takes three steps: create a client, build the parameters, and await the call.

```rust
use anthropic::{
    Client,
    types::messages::{MessageCreateParams, MessageParam, Model},
};

#[tokio::main]
async fn main() -> anthropic::Result<()> {
    let client = Client::from_env()?;

    let params = MessageCreateParams::builder()
        .model(Model::ClaudeOpus5_6)
        .max_tokens(1024)
        .messages([MessageParam::user("Hello, Claude")])
        .build();
    let message = client.messages().create(params).await?;
    println!("{}", message.text());
    Ok(())
}
```

Watch the import paths. `Client` sits at the root of the `anthropic` crate, while `MessageCreateParams`, `MessageParam` and `Model` come from `anthropic::types::messages`. Because the SDK is async, `main` carries the `#[tokio::main]` attribute, and returning `anthropic::Result<()>` lets you propagate errors with `?`.